A build engineer's startup script on a Linux SSH host runs the container's own Claude Code and forwards only the arguments he recognizes. Developers' sessions stop before the first message, showing this card:

```
Your organization's launcher started a different Claude Code version
```

Claude Desktop on 3P checks what a corporate launcher, the organization's program that starts Claude Code, has started. Before sending the first message to a release other than the one it passed, Claude Desktop confirms that Claude Code received the `--settings` and `--managed-settings` options and that Claude Code's usage analytics are off. When a check fails, Claude Desktop stops the process and shows that card.

The card's details tell him which check failed. A launcher running its own copy has to pass on every option and every environment variable that it receives, so he should remove the filtering.